**An editor who can't add the code**

Noor has been working in a colleague's Claude project since it was upgraded. She tries to attach the campaign's cost code, can't, and sees that the old code is gone too.

The new version of projects, in beta, handles project tags on Claude Enterprise differently. Only the project's creator or an Admin API key can tag it, so Noor needs to ask the colleague who created it or whoever runs the Admin API, which is also in beta and uses the `chan_` ID from the project's URL.

Upgrading a project copies its tags, but projects upgraded on or before November 30, 2026 may need them added again. Projects protected with trusted devices can't be tagged yet. Spend counts toward a tag only from when it's added, so the code should go back on promptly.